A middleware in the Anthropic PHP SDK that already holds an answer, such as a cached response, can return it without the request being sent. One that wants follow-up requests, a custom retry for example, can send more than once, and an ordinary one sends exactly once. All three cases turn on how often the middleware invokes `$next`, the closure that runs the rest of the chain and sends the request.

```php
use Psr\Http\Message\RequestInterface;
use Psr\Http\Message\ResponseInterface;

// $cached is a ResponseInterface or null
$useCache = function (RequestInterface $request, \Closure $next) use ($cached): ResponseInterface {
    return $cached ?? $next($request);
};
```